**Getting another AI service's memories in one copyable block**

To pull everything a previous AI service knows about you into one chat, ask it for a full list in a single code block, with each line written as `[date saved, if available] - memory content`. The request should cover both stored memories and context picked up from earlier conversations, so that one copy captures it all. Anthropic's recommended export prompt for Claude's experimental memory import asks for exactly this, opening with "I'm moving to another service and need to export my data."